Months after rolling out Claude Enterprise, a biotech company's security manager wants her current data-handling rules to cover it, and she worries that monitoring would start from a blank slate. Forcepoint's integration with the Claude Compliance API addresses both points. It ingests every conversation, file upload, piece of generated content, and user activity into a unified AI governance dashboard. There, security teams apply their existing DLP (data loss prevention) and DSPM (data security posture management) policies across all Claude interactions to detect sensitive data exposures, enforce compliance, and maintain a complete audit trail. Historical activity is backfilled the moment the connector is deployed.

Before deploying it, she asks the Primary Owner to enable the Compliance API in Organization settings > API, because only that role has the toggle. With an access key created, she follows the Forcepoint setup guide.